**Claude Enterprise billing questions from a finance team**

**How is Claude Enterprise priced?**
It uses a per-seat, usage-based model. The organization has one consumption pool that all users share.

**What does the plan cover?**
Chat, Claude Code, Claude Cowork and Claude Design, plus Claude in existing tools including Microsoft 365, Chrome and Slack.

**Can we see Office, browser and Slack usage separately?**
Yes. Claude for M365 (the Excel, PowerPoint, Word and Outlook add-ins), Claude Design (beta), Claude in Chrome and Claude Tag (Claude in Slack, beta) all draw on the organization's usage, and each is listed as a separate product in Analytics, in the spend export and in the Analytics API.

**Do the Microsoft 365 add-ins need their own limits?**
Claude for M365 is already subject to the organization's org, group and per-user spend limits, along with its model restrictions.

**At what rate is Claude Design charged?**
Claude Design, which is in beta, bills from the organization's consumption at standard API rates. Org, group and per-user limits apply to it.

**Why not set one organization-wide limit and stop there?**
The org-level limit is available as a hard ceiling across all users and surfaces, but it needs care. When it is hit, everyone is affected simultaneously, which can be disruptive. Most admins find that limits at the group and user level produce better outcomes with less operational risk, because they are targeted and don't cut off the entire organization.